**Block other accounts after a member signs in**, the Enterprise Admin Console switch that keeps personal and other organizations' accounts out of Claude Desktop, has a limited reach. It doesn't cover sign-ins that happen outside Claude Desktop, such as claude.ai in a browser or the mobile apps. It also works per computer login, so other computer logins on the same device fall outside the block.